Matching on the wording of error messages is how a bike-share operator's Slack admin tool decides what went wrong, and the list of string patterns keeps growing.

The Claude Tag API (beta, Claude Enterprise organizations only) gives the tool something structured to branch on. Its failures arrive in the standard Claude API error shape. When a single HTTP status has several possible causes, the body can hold a code at `error.details.error_code`. A `403`, for example, may carry `api_key_scope_missing`, meaning that the key lacks the scope the endpoint requires.

The handler therefore reads the code first and looks it up among the API's error codes. The field isn't always there, so a response with no code, or with an unlisted one, is handled by its status. If the tool calls the API through an SDK or the `ant` CLI, installing the latest version comes before any debugging.